`.mcp.json` is the configuration file that Phase 5 of `/plugin-dev:create-plugin` has Claude create when a Claude Code plugin integrates with MCP (Model Context Protocol). It specifies the server type, which is stdio for local servers and SSE for hosted ones. It also holds the command and args, written with `${CLAUDE_PLUGIN_ROOT}`, an `extensionToLanguage` mapping if the server is an LSP, and environment variables as needed. The plugin-dev command further directs Claude to document required environment variables in the README and to provide setup instructions.